Priya runs long refactoring sessions in Claude Code and has been scrolling back through the terminal to copy down which tools Claude used and with what arguments. A `PreToolUse` hook can keep that record for her. A hook is a handler that Claude Code runs automatically at a set point, and `PreToolUse` runs after Claude creates a tool's parameters and before the call is processed.

Along with the common input fields, the hook receives `tool_name`, `tool_input`, and `tool_use_id`. A command hook reads this JSON on stdin:

```bash
#!/bin/bash
jq -c '{tool: .tool_name, id: .tool_use_id, input: .tool_input}' >> tool-calls.log
```

The contents of `tool_input` depend on the tool. A `Bash` call carries `command`, while a `Write` call carries `file_path` and `content`, so her script should check `tool_name` before reading specific fields. `EndConversation` calls never trigger `PreToolUse`.